# Worked example: one user's week in the Claude Enterprise Analytics API

Priya belongs to a Claude Enterprise organization. Midweek she begins using Chat and Cowork unified, the experience that brings Cowork's features into claude.ai chat. Her week shows how the Claude Enterprise Analytics API counts activity.

**Monday.** Her only activity is a local Claude Code session with no tool use and no git activity. She is not active that day. Being active takes at least one chat message, one Claude Code session (local or remote, associated with the organization) with tool use or git activity, or one Cowork session with tool use or message activity.

**Tuesday.** She sends chat messages inside a classic project, a project that bundles chats. She is active. With user activity filtered by that project, the day's activity is in `chat_metrics`.

**Wednesday.** She starts on Chat and Cowork unified. Her activity for the day may be split across products, and the split is not guaranteed.

**Thursday.** She sends a chat message in Chat and Cowork unified and works in the project again. All of that day's project activity goes to `chat_cowork_unified_metrics.chat`, since project activity for a day is counted in only one place. The project filter accepts classic IDs only; passing an ID that begins with `chan_` returns a 400 error.

**Friday.** She uses the unified experience and also voice mode, which can still be reported under chat or Cowork. She may show up in both sets of daily counts.

**In the summaries.** Her unified activity feeds `chat_cowork_unified_daily_active_user_count` on the relevant days, plus `chat_cowork_unified_weekly_active_user_count` and `chat_cowork_unified_monthly_active_user_count`. A weekly window spanning Tuesday and Thursday can include her in both the chat count and the unified count, although those activities fell on separate days.